"What should this person eat?" is a weak way to open a prompt to Claude, since it is a question rather than an instruction that defines the task. A stronger opening is "Generate a one-day meal plan for an athlete that meets their dietary restrictions." This before-and-after pair is how the Claude Academy course on Claude with Google Cloud's Vertex AI demonstrates its clear and direct approach to a prompt's first line.